Left alone, an advisor model in the Claude Messages API's beta advisor tool may generate up to its full output cap every time the executor (the task-running model) calls on it. You can set a tighter limit, as low as 1024 tokens, but remember that thinking is counted alongside the advice text. The control is the integer `max_tokens` placed on the tool definition itself, an option that Managed Agents does not offer. A Python SDK `tools` list at the minimum:

```python
tools = [{
    "type": "advisor_20260301",
    "name": "advisor",
    "model": "claude-opus-4-8",
    "max_tokens": 1024,
}]
```